A game studio routes its character-dialogue traffic through a gateway that tallies usage per title, and every developer's shell points Claude API calls at it. One of them is about to create service accounts with Terraform while signed in as organization admin.

The shell setting matters here. When `ANTHROPIC_BASE_URL` names a proxy or gateway, the beta Anthropic Terraform provider (`anthropics/anthropic`) can send the admin token, the one from an `org:admin` login, to that address. Removing the variable for the Terraform process prevents it. Each Terraform command starts with `env -u ANTHROPIC_BASE_URL`:

```bash
env -u ANTHROPIC_BASE_URL terraform plan
env -u ANTHROPIC_BASE_URL terraform apply
```

The prefix affects only the command it precedes, so it has to be repeated every time, and the studio's other tools keep using the gateway.